Adding `.beta()` to a batch call while leaving the old import in place produces a mismatch that is easy to overlook, as the class name in the method body reads the same either way. In the Claude Java SDK, params classes for Message Batches (asynchronous Messages API requests) have identical names on the beta and non-beta paths. Look at the client path first, then import accordingly: `client.beta().messages().batches()` takes the `BatchCreateParams` from `com.anthropic.models.beta.messages.batches`, while `client.messages().batches()` takes this one:

```java
import com.anthropic.models.messages.batches.BatchCreateParams;
```